`subagents.predefined_agents`, the roster of a `multiagent_20261001` coordinator in Claude Managed Agents (beta), accepts three kinds of entry. One is a bare agent ID string like `"agent_abc123"`. Another is an agent reference object, `{type: "agent", id, version?}`, in which `version` is optional. The third is `{type: "self"}`, which allows the coordinator to spawn copies of itself. All three can share one list, as in this Python fragment:

```python
"predefined_agents": [
    "agent_abc123",
    {"type": "agent", "id": test_writer.id, "version": 4},
    {"type": "self"},
]
```